Training data cutoff and reliable knowledge cutoff are separate dates for Claude Opus 4.5: August 2025 for the first and May 2025 for the second. The reliable cutoff is the date through which a model's knowledge is most extensive and reliable, and this model shows that it can fall before the training data cutoff. Current models have later reliable cutoffs: June 2026 for Claude Fable 5.2 and Claude Haiku 5.5, and October 2026 for Claude Opus 5.6 and Claude Sonnet 5.6.